# Errors to Catch in an /alts-brief Deliverable

The /alts-brief skill in Anthropic's Claude for Financial Advisors plugin sets rules for citations, links and file formats in its alternative-investments brief. Each item below names a departure from those rules and the correction. A "read" is one data pull from a connected platform, and the Sources line is the line above the position table that gives each platform's status.

**A citation has lost its figure.** One that a read returned belongs beside its own value or in a numbered note under the table. Attaching it to a different figure, or omitting it, prevents a reviewer from checking the number against its platform.

**A citation was trimmed.** The platform name, citation id and page all stay, and the platform's name is added if the read's form lacked it. The document's name is the one element that may be shortened.

**Links are gathered in a list.** Each link returned under `sources:` has a single home, its platform's entry in the Sources line, where it follows the status in full.

**A link was dropped because the status wasn't `OK`.** The link is kept whatever status the read returned.

**Disclaimer wording appears in the text.** A platform's disclaimer is present only as a link in that same entry.

**A .docx or .pdf was produced unasked.** The first pass is markdown. Heavy formats are materially slower to make, so Claude asks whether the advisor wants a conversion and creates one only on request.

**A draft was converted.** While a same-date data conflict is open, its blocking question leads the close of the chat reply and the format question is held until it is answered. A draft does not become a .docx or .pdf.